The Claude Platform, according to Anthropic, supports building and deploying long-running agents at scale. Anthropic says that credentials stay out of the sandbox, encryption is built in, and state persists automatically. Session tracing records what every agent did and why, and built-in analytics help improve agent performance. Anthropic also states that the underlying harness is optimized for Claude, so that agents improve as the model improves.